# Worked example: an AWS SSO profile inside Claude Code's Bash sandbox

Priya is logged in to AWS through an SSO profile named `staging`. She asks Claude Code to run an `aws` command with `--profile staging` while Bash sandboxing is on, and the command reports missing credentials.

**Why it failed.** The sandbox hides the saved credentials of tools such as `aws`, `gcloud`, `az`, and `vault` by default. Her login is intact, so repeating it would change nothing.

**First attempt.** She adds `aws *` to `sandbox.excludedCommands`, the patterns for commands that can run unsandboxed. The error remains, because an `aws` command with `--profile` or an `AWS_PROFILE=` prefix stays sandboxed under that pattern. Such a command needs `allowRead` and `allowWrite` entries.

**The fix.** In her user settings she adds the tool's location to `filesystem.allowRead`. Profiles that assume a role or use SSO take an extra step: she creates `~/.aws/cli/cache` and adds it to `filesystem.allowWrite`. Since hers is an SSO profile, `~/.aws/sso/cache` goes in too.

```json
{
  "sandbox": {
    "filesystem": {
      "allowRead": ["~/.aws"],
      "allowWrite": ["~/.aws/cli/cache", "~/.aws/sso/cache"]
    }
  }
}
```

**What she accepted.** Any sandboxed command can now read that location. It can also replace the cached credentials, or leave a symlink in a cache folder that later makes `aws` write a file outside the sandbox. Had her organization restricted `allowRead` to managed settings, she would have needed to ask her administrator for the entry.

**Logging in later.** She runs login commands outside the sandbox. On Linux and WSL2, a file that a sandboxed command writes into a hidden folder can be discarded with no error.